**`terraform apply` re-enables a federation rule disabled elsewhere**

`terraform apply` restores a federation rule in a workspace when an `anthropic_federation_rule_workspace` resource names that workspace and someone disabled the rule there outside Terraform. With the Anthropic Terraform provider, `terraform plan` shows the change beforehand. One condition alters the meaning: while `applies_to_all_workspaces` is `true`, the rule is enabled in every workspace, so the outside change only edits the `workspace_ids` list. The Compliance API holds a record of the change and of who made it.